Tomás has two unapproved message bridges in progress. He passes one to `--dangerously-load-development-channels` and lists the other under `--channels`, assuming that switching on development mode covers the whole session. Only the first one registers.

In Claude Code, these bridges are channels: MCP servers that push events into a session. During the research preview, a channel must be on the approved allowlist to register, and custom channels aren't on it. The development flag bypasses that allowlist per entry. Combining it with `--channels` doesn't extend the bypass to the `--channels` entries, which still need to be allowlisted. Each custom channel Tomás is building therefore stays on the development flag, named as `server:<name>` or `plugin:yourplugin@yourmarketplace`, in an interactive session where he can confirm the prompt. The `channelsEnabled` organization policy applies regardless.